A parser that accepts only `pending`, `active`, `paused`, `archived` and `failed`, or only `cowork_remote`, `claude_tag` and `claude_projects`, risks breaking when the Claude Enterprise Compliance API returns a remote session with a newer value. A parser that rejects unknown fields has the same weakness. The remedy is to let unfamiliar `status` and `product_surface` values pass through and to skip unexpected fields, which is what makes a handler forward-compatible.